`ip_ranges_version` guards IP allowlist writes in the Claude Admin API (beta) against stale data. When the value sent no longer matches the stored list and the request would change that list, `POST /v1/organizations/ip_allowlist` returns 409 and nothing is saved. Recovery means reading again, reapplying the change and sending the result, as in Python:

```python
import anthropic

client = anthropic.Anthropic()
latest = client.beta.organization.ip_allowlist.retrieve()
client.beta.organization.ip_allowlist.update(
    ip_ranges=[*latest.ip_ranges, "2001:db8::/48"],
    ip_ranges_version=latest.ip_ranges_version,
)
```